**Q: When do I grab the results? My setup for self-hosted Claude Managed Agents spins up a fresh container for every session.**

Collect them once the container has exited. For a container that you start for each session, the pattern has three parts. First, stage the session's files by putting them in a directory. Second, mount that directory into the container as the working directory, which is where the agent keeps its files. Third, after the container exits, pick up the output files.

The mount does the job in this setup because no API serves a sandbox's working directory. Attaching Git repositories and using the Files API are the methods for sandboxes that Kubernetes or Docker Compose run.